"Sign me up for yoga on Monday, Wednesday and Friday," a gym member writes. The reply from `claude-opus-5-6` carries just two booking calls, the logs show no error, and the developer suspects a bug in her own parsing.

The parser may be fine. Her booking tool uses strict tool use on the Claude API, where `strict: true` makes inputs follow the tool's JSON Schema. A strict call might fail to match that schema, or might name a client tool that isn't in the request. On models later than Claude 5.5, the response can then contain fewer tool calls than expected, and no error is raised. The app should compare the `tool_use` blocks it received with what the member asked for before confirming three classes. Rarely, the response stops with `schema_enforcement_failed`; discard it and run none of its calls.